**Scope of the Model deprecations page: the whole Claude lineup**

The Model deprecations page of the Claude Platform docs is linked from the Claude Opus 5.5 overview, but its coverage is much wider than that one model. It gives lifecycle status and retirement commitments for every Claude model. A developer can therefore open https://platform.claude.com/docs/en/about-claude/model-deprecations for Claude Opus 5.6, Claude Sonnet 5.6, Claude Haiku 5.5 or Claude Fable 5.2 just as readily as for Claude Opus 5.5.